Before creating an agent in Claude Managed Agents (beta), collect the instructions your Claude Agent SDK project keeps in `system_prompt` (`systemPrompt` in TypeScript) and in its layered `CLAUDE.md` files, since they all map to a single string. A weather agent on `claude-opus-5-6`, for instance, passes `"You are a concise weather assistant."` to Python's `client.beta.agents.create`. The parameter is `system`, spelled `System` in C# and Go and `system_` in Ruby.

```python
system="You are a concise weather assistant."
```